**Retiring Claude Opus 5 from a live conversation**

Conversations begun on Claude Opus 5 need a new model, and the candidates are Claude Opus 5.5 and Claude Sonnet 5.5. Only the first keeps the existing reasoning: Claude Opus 5.5 reads Claude Opus 5's `thinking` blocks, and Claude Sonnet 5.5 does not (nor does it read Claude Opus 5.5's). For conversations begun on any Claude Fable or Claude Mythos model, both candidates fail to read the blocks. The test at work is the model check, which asks whether the current model reads the producing model's blocks.